**Q: I'm new to Claude Code. Does it have anything like the "jump to definition" or "find usages" features in my editor?**

Claude Code gained this in version 2.0.74, which added an LSP tool. LSP stands for Language Server Protocol, and the tool provides code intelligence features such as go-to-definition, find references and hover documentation. Those first two match the editor features you describe.

If you are also still setting up your terminal, the 2.0.74 release extended the `/terminal-setup` command to four more terminals: Kitty, Alacritty, Zed and Warp.